`handleItem()` in TypeScript, `HandleItem()` in Go, and `handle_item()` in Python are the three SDK spellings of one worker method in Claude Managed Agents (beta). A webhook-triggered self-hosted worker drains the environment's work queue and passes every work item it claims to this method. For each item, the method downloads skills, runs tool calls, posts the results back, and then returns. In Python, with `work` as the claimed item, the call looks like this:

```python
await client.beta.environments.work.worker(workdir="/workspace").handle_item(
    work_id=work.id,
    environment_id=environment_id,
    session_id=work.data.id,
    environment_key=environment_key,
    work_secret=work.secret,
)
```